To keep a tool function from executing while iterating the PHP SDK's beta tool runner for the Claude API, answer all of Claude's pending calls yourself. That means handing the runner the assistant turn plus a user turn with one `tool_result` per call. Supplying just the assistant half does not block anything, and the runner goes on to execute the tools. Both halves are passed to `pushMessages`:

```php
$runner->pushMessages(['role' => 'assistant', 'content' => $message->content], ['role' => 'user', 'content' => $toolResults])
```